**How do I start the Claude Agent SDK Resume Generator demo?**

*Total beginner here. I found the resume demo in anthropics/claude-agent-sdk-demos and I'm not sure what to type, or where I tell it whose resume to make.*

Two commands are enough. The first installs the dependencies, and the second launches the Resume Generator demo with the person's name passed as an argument:

```bash
npm install
npm start "Person Name"
```

Replace `Person Name` with the name of whoever you want a resume for, keeping the quotation marks as shown. From there the demo researches that person with web search and generates a one-page resume. When it finishes, open `agent/custom_scripts/resume.docx` to see the Word document it made.